**Questions and answers: whose settings does a helper agent run with?**

These answers cover multiagent orchestration in Claude Managed Agents, a beta feature (header `managed-agents-2026-04-01`), with the `multiagent_20261001` type. Amazon Bedrock does not offer that type and accepts only `coordinator`.

*How many sorts of helper are there?*
There are two, predefined and inline. Any subagent that receives a delegated task, and any agent inside a workflow run (a background program that runs many agents), belongs to one of them. Either sort is usable under the `subagents` setting and under the `workflows` setting of the `multiagent` block.

*Which sort can run on a different model than the main agent?*
A predefined agent can. You create it beforehand and list it in the block, and it brings its own model, system prompt, tools, MCP servers, and skills. Entries in `subagents.predefined_agents` are available for delegation, and entries in `workflows.predefined_agents` are available to workflows.

*What does an inline agent work with?*
It borrows the model, tools, MCP servers, and skills of the agent that the session runs. An inline agent is never saved. The session's agent or a workflow defines it at the moment work is handed out, and a workflow writes a system prompt for each one it defines. The switches are `subagents.inline_agents` and `workflows.inline_agents`, and both start out on.

*Can the main agent hand work to duplicates of itself?*
Yes. Adding `{"type": "self"}` to a `predefined_agents` list lets copies of the listing agent do the work.

*A session was created with agent configuration overrides. Which agents do they reach?*
They reach the agent that the session runs and its `self` copies. An agent that is referenced by ID is unaffected and keeps its own configuration.